**After updating Claude Code in VS Code, my background sub-agents stopped filling the chat with their steps. Where did all that detail go? Also, do mods draw in the panel if we're on Vertex?**

The detail is in `/tasks`, which keeps the full transcript. In Claude Code 2.1.304, the VS Code extension changed background sub-agents to appear as one status line under their Agent card instead of streaming every step into the chat.

As for Vertex, yes. The same release added mod drawing in the chat panel for sessions on Amazon Bedrock, Google Vertex AI and Microsoft Foundry, for sessions behind an LLM gateway, and for sessions with telemetry turned off.